A sports ticketing company's authorization server refuses any token request that lacks a registered client. The developer onboarding refund agents from a self-hosted Claude Managed Agents deployment reaches for the usual client secret.

For workload authorization grants, the JWTs that the deployment trades for access tokens, a required client is registered with `private_key_jwt` under the deployment's key set. Its client ID must be something other than the deployment's issuer URL.

The client authenticates with a signed client assertion. The assertion's `aud` is the authorization server's issuer URL, and its `exp` is 150 seconds after its `iat`. The administrator allows this client only the JWT bearer grant type (RFC 7523) and accepts each `jti` once. Afterward the client ID goes to the deployment's operator. This registration applies only when the authorization server requires a client, as the ticketing company's does.